Ifeoma Nwosu maintains a mod for her team's Claude Code setup and wants certain tool calls signed off by a human, with no automatic route to approval. She also wants her mod to tell harmless lookups apart from calls that change things.

Claude Code 2.1.304 added both pieces to a mod's `tool.check` hook. The mod can put this in its answer:

```
decider: "person"
```

With that set, only the permission dialog or a host's callback can approve the ask. Where nobody can be asked, the call is refused and the mod's reason is given. The same release added `e.isReadOnly` to the `tool.check` event, and it is set when the tool call is read-only. Ifeoma's mod can check `e.isReadOnly` and answer with `decider: "person"` for the calls where it isn't set.